**Q: Can an agent in self-hosted Claude Managed Agents choose where its model calls are processed geographically?**

Yes, provided your server's inference provider is `anthropic`, the Claude API. In that case an agent pins the region where inference runs by setting the `inference_geo` field. Some SDK languages spell it differently:

- Java and PHP: `inferenceGeo`
- C# and Go: `InferenceGeo`

The field is exclusive to `anthropic`. If `inference.provider` is `bedrock`, `vertex`, `foundry`, or `gateway` (your own model gateway), the server refuses any request that sets it, so omit it there. One side effect applies on `anthropic`: the server doesn't make its default request for server-side model fallback for agents that pin a region.